A break profile lists each cause of preserved-thinking breaks found in a Claude API harness, that is, each edit that invalidates thinking blocks on models such as Claude Fable 5.1 or Opus 5.5+. Four things describe a cause: its `pattern`, its site in the code (file and line), whether the edit is deliberate, and the number of turns of reasoning it costs. The list is ranked by reasoning lost, so the most expensive cause stands at the top.